A graduate student uses Claude Code on his own laptop for simulation code and changes permission modes through the day. He has installed an add-on that approves calls, and he wants to know what each mode still protects.

The add-on is a mod that handles the `tool.check` event. His setup has no managed settings, no `managed-mcp.json` file, and no Team or Enterprise `/login` as the session's credential. Under those conditions, three modes each add their own outcome:

- **Auto mode**, where a classifier reviews actions instead of you: a call the mod approves can run without a classifier check.
- **`dontAsk` mode**: the mod can approve a call that nothing but the mode would deny.
- **Plan mode**: the mod can't approve a call that isn't read-only, such as a file edit or a shell command that writes.

Of the three, plan mode is the one that limits the mod's approvals.